**Q: Could someone lay out the steps, in order, for chatting with a Claude Managed Agents session from a shell script using `ant`? Also, what has to be installed?**

You need `ant` 2.14.1 or later and `jq`. The pattern is called stream-before-send, and it has five steps:

1. Open the event stream on a file descriptor through process substitution.
2. Give it a moment to connect.
3. Send the kickoff message.
4. Read events from the descriptor.
5. Close the descriptor.

```sh
exec {stream}< <(ant beta:sessions:events stream --session-id "$SID" --format jsonl)
sleep 1
ant beta:sessions:events send --session-id "$SID" \
  --event '{type: user.message, content: [{type: text, text: "Summarize X"}]}' > /dev/null
while IFS= read -r -u "$stream" event; do
  case $(jq -r .type <<<"$event") in
    session.status_idle|session.status_terminated) break ;;
  esac
done
exec {stream}<&-
```

Opening comes before sending because the stream delivers only events emitted after it opens.